**We generate quiz questions with the Claude API, and quality is uneven. How would I structure a draft-then-fix flow where my code can step in halfway?**

Use a self-correction chain. It is the most common form of prompt chaining, which means splitting a task into sequential API calls to Claude. There are three steps:

1. **Generate:** Claude drafts the quiz questions.
2. **Review:** Claude checks that draft against your criteria, for example one correct answer per question and no repeated topics.
3. **Refine:** Claude revises the draft based on the review.

Make each step a separate API call. That separation is what lets your code step in, because you can log a result, evaluate it, or branch at any point in the sequence. For instance, you might store every review and send a draft down a different path when its review lists many problems.